A travel-booking chatbot runs in one workspace of a Claude Console organization, under one API key. Its developer has been adding up tokens from application logs and now wants a week's total split by service tier, such as `priority`.

The usage endpoint of the Usage and Cost Analytics API (beta) can filter to that workspace and key and group by `service_tier`. With no time bucket set, the result is one row per tier, covering the whole week. In the Python SDK:

```python
client = anthropic.Anthropic()

rows = client.beta.organization.analytics.usage.list(
    starting_at="2026-09-01T00:00:00Z",
    ending_at="2026-09-08T00:00:00Z",
    workspace_ids=["wrkspc_01JwQvzr7rXLA5AGx3HKfFUJ"],
    api_key_ids=["apikey_01Rj2N8SVvo6BePZj99NhmiT"],
    group_by=["service_tier"],
)

for row in rows:
    print(f"{row.group.service_tier}: {row.usage.total_tokens}")
```

The developer replaces both IDs with real ones, found through the List API Keys and List Workspaces endpoints or in the Claude Console.